**Our bot sends the next queued `user.message` whenever a Claude Managed Agents session reports `session.status_idle`. Idle means "ready for the next prompt", right?**

Only sometimes. `session.status_idle` says that the agent has stopped working and awaits input, and there are three situations behind it:

- It is waiting for a `user.message` to continue.
- It is blocked on a `user.custom_tool_result` or a `user.tool_confirmation` from you.
- It paused because the session budget cap was reached.

The `stop_reason` attached to the event tells you why it stopped, so branch on that before dequeuing a prompt. A session blocked on pending tool events shows `stop_reason: requires_action`.

The reverse assumption also fails: with async tools, a call can be waiting on your client while no idle event is emitted at all.